**Q: `claude plugin eval` tells me something "cannot be disallowed". I'm only trying to block a tool during the eval. What's wrong with my command?**

Two things are worth checking when the Claude Code command `claude plugin eval` reports `cannot be disallowed`.

The first is the tool name. Use a built-in tool's exact name with `--disallow-tools`.

The second is argument order. The target of the eval has to come before `--disallow-tools` on the command line, like this:

```
claude plugin eval <target> --disallow-tools <exact built-in tool name>
```

If your target currently sits after the flag, move it ahead of the flag, correct the tool name if needed, and run the eval again.